"How many captions can I put in one request?" asks the developer of a birdwatching photo log. Her Python script groups photo captions into shared prompts for the Claude API to check against a list of unsafe categories, and she is tempted to send the whole week's captions at once to save the most money.

This is batch content moderation, where several messages share one prompt, and the size of each batch involves a trade-off. Larger batches can lower costs, but they might also cause a slight drop in quality. Finding the optimal size for a particular use case might take experimentation. She can run the same captions through `claude-haiku-4-5-20251001` in groups of different sizes, compare both the cost and the moderation results, and settle on the size that suits her app. Longer responses from bigger groups might also call for a higher `max_tokens`.